**Comparison: comment tools and supplementary ticket tools in the Zoho Desk plugin**

"Zoho Desk MCP for Customer Support Automation" is how the Claude marketplace describes its Zoho Desk plugin. The listing says that the plugin offers MCP tools (named operations available to Claude) for managing tickets, contacts and knowledge base articles, with the purpose of automating Zoho Desk customer support workflows. Two groups of those tools both concern tickets but are built on different patterns.

| | Comment tools | Supplementary ticket tools |
|---|---|---|
| Number | Five | Four |
| Names starting with "get" | getTicketComments, getTicketComment | getTicketsByContact, getTicketsMetrics, getTicketHistory |
| Other names | createTicketComment, updateTicketComment, deleteTicketComment | markTicketAsRead |

The comment group applies several actions to a single object, the ticket comment. One tool creates a comment, another updates it and a third deletes it, while reading is divided between a plural name and a singular one. Every name in the group contains "TicketComment".

The supplementary group works the other way round, with each tool pointing at a different subject. Contacts figure in getTicketsByContact, metrics in getTicketsMetrics and a ticket's history in getTicketHistory. The fourth, markTicketAsRead, stands out because its name begins with "mark" and refers to marking a ticket as read. None of these four names starts with "create", "update" or "delete", whereas the comment group has one tool for each of those verbs.